A theater's box-office agent is told in its prompt to ignore most of the operations on the ticketing server and only look up seat availability. The developer would prefer that the other operations not be available at all.

In Claude Managed Agents, the `mcp_toolset` entry that grants an MCP (Model Context Protocol) server's tools supports an allowlist. `default_config: {enabled: false}` turns the server's tools off, and `configs` turns chosen ones on:

```json
{
  "type": "mcp_toolset",
  "mcp_server_name": "ticketing",
  "default_config": { "enabled": false },
  "configs": [
    { "name": "check_seats", "enabled": true }
  ]
}
```

Here `check_seats` stands for the bare tool name as the MCP server reports it. Each `configs` entry accepts only `name`, `enabled` and `permission_policy`. It has no `type` field and takes none of the web settings that `web_search` and `web_fetch` accept in the agent toolset.